Before calling Claude Platform on AWS, you have to locate an identifier that both consoles display. The AWS Console service page lists it in its **Workspaces** section, and the Claude Console shows it under a heading with the same name. It identifies a resource that you create in the AWS Console after finishing account setup and that is tied to exactly one AWS region. This value is the workspace ID.